Hannah maintains a dashboard for a research lab. One tab should show a browsable history of what an agent has done in a conversation, and another should show the activity as a feed. She wonders whether one call serves both tabs.

Beta Managed Agents in the Anthropic TypeScript SDK offers two separate ways to read a session's events. For the history tab, `list` fetches the events and returns a page type, `BetaManagedAgentsSessionEventsPageCursor`. For the feed tab, `stream` streams them and returns `BetaManagedAgentsStreamSessionEvents`.

```ts
client.beta.sessions.events.list(sessionID, { ...params });
// GET /v1/sessions/{session_id}/events

client.beta.sessions.events.stream(sessionID, { ...params });
// GET /v1/sessions/{session_id}/events/stream
```

Both are GET requests, and both take `sessionID` first. The streaming path is the listing path with `/stream` added at the end, and the return types differ, so Hannah writes a handler for each tab.